**Troubleshooting the Claude Cookbook's `FlexibleOrchestrator` (Python)**

`FlexibleOrchestrator` is the class in the orchestrator-workers recipe: an orchestrator call plans subtasks in XML, and one worker call handles each subtask.

*Symptom: descriptions print as `>Write a detailed ... etc.)<`.* The recipe's sample output shows this too. The cause is in `parse_tasks()`, the function that turns task XML into dictionaries:

```python
current_task["description"] = line[12:-13].strip()
```

The slice is one character short on each side, so the final `>` of `<description>` and the first `<` of `</description>` survive. Using `line[13:-14]` removes both.

*Symptom: the audience or key features passed in `context` have no effect.* The dictionary is unpacked as template variables, as in `self._format_prompt(self.orchestrator_prompt, task=task, **context)`, and the worker prompt is filled with `**context` as well. A value is only inserted where a matching placeholder exists. The example's `ORCHESTRATOR_PROMPT` uses only `{task}`, and `WORKER_PROMPT` uses only `{original_task}`, `{task_type}` and `{task_description}`. Add `{target_audience}` and `{key_features}` to the templates if the model should see those values.

*Symptom: a result reads `[Error: Worker '<type>' failed to generate content]`.* That worker's extracted content was empty or whitespace. The run continues on purpose:

```python
if not worker_content or not worker_content.strip():
    print(f"⚠️ Warning: Worker '{task_info['type']}' returned no content")
    worker_content = f"[Error: Worker '{task_info['type']}' failed to generate content]"
```

*Check after editing a prompt: tag names.* Both templates display the exact XML layout expected back, which keeps parsing reliable. The helper `extract_xml(text, tag)` pulls content by tag name, and the code asks for `"analysis"` and `"tasks"` from the orchestrator and `"response"` from each worker. If you rename a tag in a prompt, change the matching `extract_xml` argument.